The **Enable** button on a destination's Claude Console page is the last step in reviving a disabled OpenTelemetry destination (an OTLP endpoint that receives Claude API spans). Before clicking it, fix whatever caused the disabling and confirm the fix with **Send test**. Export then starts again within about a minute. The reverse is similar in timing: deliveries end within about a minute of disabling or deleting a destination.